Warm-up ideas for a community choir have run dry, so the accompanist, who knows some Ruby, decides to ask Claude from a script. She has an empty terminal and no project yet. The Claude API quickstart for Ruby sets everything up as a Bundler project, in which Bundler adds the `anthropic` gem and later launches the code:

```bash
mkdir claude-quickstart && cd claude-quickstart
bundle init
bundle add anthropic
```

Her code goes into a file named `quickstart.rb`, and its first line loads the Anthropic Ruby SDK:

```ruby
require "anthropic"
```

Once the rest of the request is written, she starts the script through Bundler:

```bash
bundle exec ruby quickstart.rb
```

For credentials, the SDK reads `ANTHROPIC_API_KEY` automatically. When that variable is not set, it uses the sign-in from `ant auth login`, the login command of the `ant` CLI.